Greeting-card verses are what one small print shop asks Claude for, and its developer long ago added a few arguments to make the rhymes more or less adventurous. With version 1.x of the `anthropic` Python SDK installed, each call now crashes with a `TypeError`.

The cause is the three sampling parameters, `temperature`, `top_p` and `top_k`. In 1.x they are not accepted by `messages.create()`, `messages.stream()` or `messages.parse()`, by the `beta.messages` versions of those methods, or by `beta.messages.tool_runner()`. Deleting them is the default fix when going from 0.x to 1.x:

```python
# 0.x
client.messages.create(..., temperature=0.2)

# 1.x
client.messages.create(...)
```

One exception exists. Code that sends API version `2023-06-01`, pins a model that accepts the setting (such as Claude Sonnet 4.6) and visibly depends on it can move the value into `extra_body`.